Two parties are identified by URL when an OAuth authorization server accepts a Claude Managed Agents workload authorization grant, a beta JWT that stands for an agent. The organization running the agents is identified by an Anthropic URL, known as the customer issuer, which appears in the grant's `iss` claim. The authorization server that you operate has a URL of its own, called your server's issuer, which is expected in `aud`.